**Q: Where's the "validate key" step for CMEK on Claude Platform on AWS? I can't find a button for it.**

You can't find it because there isn't one. For customer-managed encryption keys (CMEK) on Claude Platform on AWS, validation happens implicitly when you attach the AWS KMS key to a workspace: the attach call performs an encrypt/decrypt round with the key. A successful registration therefore doesn't prove that the key policy is right, since a policy problem surfaces at attach time.

You can register and attach keys in the Claude Console. The external key endpoints are also available for the same work, and access to them is authorized through IAM actions.